One recipe lookup in a meal-planning app hands the agent an entire database row: image sizes, edit history, cache flags, and an internal pointer. The agent, on `claude-haiku-5-5`, only has to pick dinners that fit a time limit.

In Claude Managed Agents (beta), the app's own code runs each custom tool and decides what result goes back to the session. That result should hold only high-signal information. Use semantic, stable identifiers such as slugs or UUIDs in place of opaque internal references, and include just the fields Claude needs to determine its next step. Bloated responses waste context and make it harder for Claude to extract what matters.

A trimmed result for this app could look like this:

```json
{ "recipe": "lemon-herb-chicken", "minutes": 35, "servings": 4 }
```

The slug `lemon-herb-chicken` replaces the internal pointer.